**Q: We have a big team, and many of the people making visuals aren't designers. Can we stop everyone from drifting off brand in Claude Design?**

Claude Design has an admin role for larger teams that addresses this. An admin can approve one standard design system and lock down edits to it. The team is then locked to that single approved system.

Anthropic says the lock helps keep designs on brand no matter who the user is, so that the work can match company guidelines. It works alongside Claude Design's normal behavior with a design system, where Claude builds with your components, checks its output against the system, and corrects it before the user sees it.